`DlpWebhookTimeoutError` is how Claude Enterprise Inference hooks report an AI security server that was too slow: the timeout you set passed with no verdict. It counts toward the circuit breaker that stops enforcement, with shadow mode (non-blocking verdicts) as the exception. A broken connection gets a separate name, `DlpWebhookTransportError`, which covers a connection that failed or dropped before the answer was complete, for instance through a failed TLS handshake, a refusal or reset, or a hostname that didn't resolve or resolved to a private address. Transport errors don't count toward the breaker.